The function half of a `BetaRunnableTool` (Claude API Java SDK, beta tool runner) is an ordinary Java lambda. It can therefore refer to objects that were created outside it, such as a database client, an API wrapper or a service class from the application. Here a `WeatherService` is instantiated once, and the lambda calls it whenever Claude requests the weather tool, whose input class `GetWeather` has the fields `location` and `unit`.

```java
WeatherService weatherService = new WeatherService();

BetaRunnableTool getWeather = BetaRunnableTool.of(
    GetWeather.class,
    input -> BetaToolResultBlockParam.Content.ofString(
        weatherService.currentWeather(input.location, input.unit)));
```